**Optional, required, named or blocked tool calls**

A tool call in a Messages API request can be left to Claude's judgment, required with Claude picking the tool, required for one named tool, or ruled out. Those behaviors map, in order, to the types `auto`, `any`, `tool` and `none`. Requiring a call fails with a 400 error on Claude Opus 5.6 and 5.5, Sonnet 5.6 and 5.5, Fable 5.2 and 5.1, and Mythos 5.2 and 5.1. The parameter that carries the type is `tool_choice`. Java and PHP developers write it as `toolChoice`, while C# and Go developers write `ToolChoice`.